`group_by[]=organization_id`, `organization_ids[]`, and `allow_excluded_organizations` are Analytics API parameters that work only with a Claude for Government tenant usage key (beta). The first splits the rows by organization. The second reads only the organizations it names, up to 100, using the `id` values from the response's `organizations` list. The third, set to `true`, reads the other organizations when the request covers an excluded one (an organization whose **Config** settings keep these keys out).

```http
GET https://<claude-for-government-host>/gateway-api/v1/organizations/analytics/cost?starting_at=2026-10-01T00:00:00Z&ending_at=2026-11-01T00:00:00Z&group_by[]=organization_id&allow_excluded_organizations=true
x-api-key: <your-tenant-usage-key>
anthropic-beta: analytics-usage-cost-2026-08-24
```